One primary key performance indicator (KPI) with a target number and 3-5 secondary KPIs measure a campaign planned with Anthropic's Marketing plugin. The brief also states the tracking method for each metric and recommends how often to report. Past results can shape the targets under one condition: when a product analytics tool is connected, Claude is told to draw on whatever historical performance benchmarks are available. The campaign-plan skill places all of this under Success Metrics.